**Q: Claude API Priority Tier contracts: annual only?**

No, a year is just the longest of four terms. A Priority Tier commitment, which gives an organization prioritized capacity on the Claude API, lasts 1, 3, 6, or 12 months. That duration is one component of the commitment, alongside the input tokens per minute, the output tokens per minute, and the model version.

These terms describe existing commitments only, because Anthropic has stopped selling Priority Tier capacity. An organization that already holds one can keep using Priority Tier through the end date of its contract. Anyone who needs guaranteed capacity today should contact Anthropic sales at https://claude.com/contact-sales.